A machine can post an acceptable daily average and still be stopped at the time of the last export, and colouring it green on a plant map would hide the outage. To avoid this, being currently down overrides the day's OEE (overall equipment effectiveness): the state is always poor, and the label gives the outage's start time as *down since*, with a zero duration never shown. Anthropic's Claude for Manufacturing plugin applies this in the floor view of its daily-production-report skill.